The developer of a job board has been asked to cut the cost of its résumé-feedback agent and needs a plan for Monday's meeting. Four strategies apply to agents built with Claude.

1. **Pick an appropriate model.** Begin with Claude Opus 5.6 for most workloads, try a lower effort level or Claude Sonnet 5.6 or Claude Haiku 5.5, and compare cost per completed task.
2. **Use prompt caching** for repeated context, such as the scoring rubric sent with every résumé.
3. **Send tasks that are not time-sensitive through the Batch API**, such as weekly summaries. Claude Managed Agents sessions cannot get the Batch API discount.
4. **Monitor token consumption** to find further opportunities to optimize.

If the job board's agent traffic becomes high-volume, Anthropic's enterprise sales team (https://claude.com/contact-sales) can be contacted about custom pricing arrangements.